A logistics software vendor sells its dispatch assistant to customers on different clouds, and an architect wants to know where the function-calling exchange with Claude is available before promising anything. The exchange is the Messages API tool loop with thinking: Claude returns a `thinking` block and a `tool_use` call, and the code answers with a `tool_result`. Anthropic lists it as stable on all of these platforms:

- Claude API
- Amazon Bedrock
- Amazon Bedrock (bedrock-runtime)
- Claude Platform on AWS
- Claude Models on Google Cloud (Anthropic managed)
- Claude Models on Google Cloud (Google managed)
- Microsoft Foundry

The architect can match each customer's cloud to an entry on that list. The tool loop is also listed as eligible for ZDR (zero data retention), with restrictions applying to Covered Models.